**Claude's sandbox made me an MP4 clip, a WAV track and a Word summary. Two have provenance metadata and one doesn't. Bug?**

That's expected. On the Claude API, C2PA Content Credentials (signed provenance data embedded in a file) are attached to supported image, video, and audio files that Claude produces in the code execution sandbox, and they're present when you download those files through the Files API.

The supported formats include:

- Images: PNG, JPEG, GIF, WebP, TIFF, HEIC, AVIF, SVG
- Video: MP4, MOV
- Audio: MP3, WAV, FLAC, M4A

Your clip and your track are both on the list. The Word summary is an office document, and office documents go unsigned, as do PDFs and text files, because none of them is a supported format for signing.